While tuning a travel booking agent, a developer decides to switch on every useful option for one custom fare lookup tool: load it only when needed, mark it for caching, enforce its input shape, and let sandboxed code invoke it. The Claude API lets optional tool definition properties be combined, but that plan hits both exceptions.

First, a tool with `defer_loading: true` (loaded on demand through tool search) can't also carry `cache_control` (a prompt-cache breakpoint). The breakpoint belongs on a tool that isn't deferred.

Second, a user-defined tool with `strict: true` (names and inputs follow the definition) can't list a code execution caller, such as `"code_execution_20260120"`, in `allowed_callers`, the array restricting who may call it.

For the fare tool, the developer picks between deferral and a breakpoint, and separately between strict inputs and calls from code execution.